A new hire on an equity research team is used to seeing valuation multiples described as "trailing" or "forward". Reading her first AI-generated earnings preview, she finds neither word and asks a colleague why.

The preview came from the `earnings-preview-single` skill in the partner-built S&P Global plugin, part of Anthropic's `anthropics/financial-services` repository. Its Ratio Nomenclature Rule requires all valuation ratios to be explicitly labeled as LTM, meaning Last Twelve Months, or NTM, meaning Next Twelve Months. The words "trailing" and "forward" are never to be used.

The labels have fixed definitions in the skill: LTM uses the most recent 4 reported quarters, and NTM uses the next 4 quarterly consensus mean EPS estimates. The rule also governs the competitor comparison table, where both LTM P/E and NTM P/E must be computed and displayed.